The 1-hour cache duration has a higher write cost than the prompt cache's 5-minute default, yet it reduced total spending in a specific case. For Claude Opus 5.6 tasks with long commands, Anthropic's testing showed a cost reduction of about 20–25 percent. Such tasks are the ones in which the default cache can expire while a command or test is running. The figure was measured on long-command tasks, so developers should match the duration to their own workload.